**Retry, wait, or reconfigure: choosing a response to a risk detection problem**

Most check problems on a self-hosted Claude Managed Agents server call for one of three responses. Risk detection runs checks that review agent sessions, and what the console page shows after a check usually tells you which response fits.

**Retry** when the page says "Failed" or "Last check didn't finish". Click **Run check**, or let the next check run. The cause may be temporary, since a check fails whenever the server shuts down in the middle of it. Read the tooltip on the **Failed** label first, though. If it says that the server's setup stopped the check, move to the third response.

**Wait** when a check never finishes. A server crash during a check leaves that check blocking new ones, and it clears 20 hours after it started. There is no shortcut through the feature's switch: turning risk detection off and on leaves the block in place. Seeing `waits for an open run` in the server log during that period is consistent with this state.

**Reconfigure** when the server's setup is the obstacle. "Last check couldn't start" means that the setup stopped the check, for example because `inference.provider` is `gateway`. The identical problem is labeled **Failed** on a server that completed an earlier check, so that label alone doesn't settle the choice between retrying and reconfiguring. The server log gives the reason.

A paused agent raises a similar choice. Resuming it resembles a retry, and it doesn't hold if nothing else changed: an agent that continues to meet the "Pause agents automatically" rule can be paused again at the next check.